An HTTP `401` rejection is what a Zoom webhook endpoint should return when it cannot verify an incoming request, and alerting the security pipeline is the fallback behind that rejection. The recommendation belongs to the Zoom plugin (`partner-built/zoom-plugin` in anthropics/knowledge-work-plugins). Its reference "Distributed Meeting Creation and Event Processing with Fallbacks" tabulates primary responses and fallbacks in a fallback matrix, where this case is labeled "Webhook verification failure".